Which setting decides whose infrastructure runs the model? A developer deploying Claude for a car dealership's trade-in email drafter was told to pick Anthropic's side, and he is looking for a field with "hosting" in its title.

In Claude in Microsoft Foundry, the setting is called **Model version**. It determines the hosting option: Hosted on Azure, an Anthropic-operated service on Azure infrastructure, or Hosted on Anthropic, an Anthropic-operated service on Anthropic infrastructure.

In the new Foundry portal, open the model card, select **Deploy** and then **Custom settings**. Expand **Model version settings**, open the **Model version** dropdown menu, and select the version labeled with the hosting option that you want. Not every model offers both; Claude Opus 5.6, for instance, is hosted on Anthropic only.